**Four first attempts that go wrong in the Anthropic C# SDK**

Developers new to the Claude API in C# often reach for a reasonable-looking line that the SDK handles differently. These four come up when adding headers and system instructions.

*1. Setting headers in an object initializer on the client.* The line `new AnthropicClient { ExtraHeaders = ... }` does not compile. `ExtraHeaders` belongs to `ClientOptions`, so the options object is handed to the constructor, and the working file includes `using Anthropic.Core;` among its imports:

```csharp
using System.Collections.Generic;
using Anthropic;
using Anthropic.Core;

AnthropicClient client = new(new ClientOptions
{
    ExtraHeaders = new Dictionary<string, string> { ["anthropic-workspace-id"] = "wrkspc_..." },
});
```

*2. Expecting those headers to apply once.* The `Dictionary<string, string>` maps header names to values, and the client attaches every entry to every request it makes, not only the next one.

*3. Relying on the environment for the workspace.* When the program authenticates with an API key, setting `ANTHROPIC_WORKSPACE_ID` produces no header at all. The id can go into `ExtraHeaders` under the name `anthropic-workspace-id`, as in the code above.

*4. Carrying the wrong system message type to the beta path.* A mid-conversation system message is an instruction placed inside `Messages` after the conversation has begun. Its ordinary type is `SystemMessageParam`; code on the beta path uses `BetaSystemMessageParam` instead.

Mistake 1 is reported by the compiler. Mistake 3 is different, because it concerns an environment variable, and what shows is only that the header never goes out.